A permission name like `messages.create` has two parts, a resource and a verb, following the short form `resource.verb`. Claude Models on Google Cloud (Anthropic managed) has 74 such IAM permissions, and together they cover 118 routes. Permissions whose verb is `get` or `list` are the read-only ones. Your organization might not have access to every route, because availability depends on feature support.